**Filling a model dropdown for Bedrock users**

*Our PHP admin panel lets people pick a Claude model, and one deployment runs on Amazon Bedrock. Which newer models should I hide there?*

Hide four. The Amazon Bedrock client in Anthropic's PHP SDK, `Anthropic\Bedrock\MantleClient`, does not have these models:

- Claude Opus 5.6
- Claude Sonnet 5.6
- Claude Fable 5.2
- Claude Mythos 5.2

Keep a separate model list for the Bedrock deployment rather than sharing one with the `Anthropic\Client` setup. Bedrock IDs differ anyway, since they take an `anthropic.` prefix, as in `anthropic.claude-opus-5-5` for Claude Opus 5.5. Adding that prefix to one of the four missing models does not make it available on `MantleClient`.